Scrollyteller, Visual short, and Visual analysis are the three formats that Claude Data can make in addition to dashboards. Scrollyteller produces scrolling stories built from a company's numbers. Visual short produces short videos that walk through the numbers. Visual analysis produces written summaries of them. Claude Data is available on Pro, Max, Ultra, Team, and Enterprise plans.